# Runbook: a Go tool runner whose history keeps growing

**Scope.** Agents built on the Go SDK's tool runner (beta), which runs tools for Claude and appends each assistant message and tool result to the conversation.

**Situation.** A multi-step job accumulates history and is heading toward the model's context window.

**Do not trim old messages by hand.** On models with preserved thinking, editing an earlier message, the system prompt, or the tools invalidates the thinking blocks that come after the edit. The following request can fail with a 400 error, and this can happen even if the agent never requested thinking.

**Use compaction.** The runner supports two kinds. Pick exactly one per runner.

*Option A: at a token threshold.*
1. Add an entry of type `compact_20260112` to the `edits` array of the runner's `context_management` request parameter.
2. Create the runner with the `compact-2026-01-12` beta. The runner doesn't add this beta for you.
3. When the conversation hits the threshold, which you can set, the API summarizes it. The runner includes the summary in later requests automatically, so the job can run past the context window.

*Option B: on demand.*
1. Supply the beta header that on-demand compaction requires.
2. At a moment you choose, call `CompactBeforeNextTurn()`. The runner compacts before its next turn.

C# uses the same helper name as Go. The equivalents are `compact_before_next_turn()` in Python, `compact_before_next_turn` in Ruby, and `compactBeforeNextTurn()` in TypeScript, Java, and PHP.

**If option B has no way to run,** look at `context_management`. A runner holding a `compact_20260112` entry there can't compact on demand.